A Python service that writes plant-care labels for garden centers shows "please shorten your text" whenever Claude Platform answers with a 400. Some of those refusals have nothing to do with the text, and the developer wants to tell them apart.

The vendor offers Enterprise Frontier Safeguards (EFS) to its customers. In a workspace with EFS on, Anthropic can refuse a request with a 400 error whose `error.details.error_code` is one of three approval codes:

```python
APPROVAL_CODES = {
    "storage_not_approved",
    "human_review_exemption_not_approved",
    "access_transparency_not_approved",
}
```

Comparing `error.details.error_code` against that set separates approval refusals from other failures. The handler shouldn't conclude that such a request went through an EFS workspace, however, because the vendor's workspace without EFS can return `access_transparency_not_approved` too. Those requests are handled by following the guidance for customers without EFS.